**No more writes to our bucket. Can I cut Anthropic's access today?**

*All workspaces are detached and nothing new has shown up in the listing. If Anthropic isn't writing, why would it still need permissions?*

Writing isn't the only thing Anthropic does there. With customer-owned storage for Enterprise Frontier Safeguards (EFS, in beta), your bucket still holds stored data after the last write. Anthropic keeps using its access to read that data and to delete whatever has expired.

A quiet listing therefore isn't the signal to revoke. Stop any pipeline from applying the Terraform setup file, contact your Anthropic account team, and wait for a reply. Remove Anthropic's grants, and only those, once the team confirms that Anthropic has stopped using the bucket.